# In-Place Update or Replacement: Four Changes to a Vault Credential Compared

Editing an `anthropic_beta_vault_credential` resource in the Anthropic Terraform provider has different effects depending on the argument. Some edits update the existing credential in place. Others replace it, which means that Terraform destroys the resource and creates it again.

| Change | Effect |
|---|---|
| `vault_id` | Replacement |
| `auth.environment_variable.secret_name` | Replacement |
| `auth.environment_variable.secret_value_wo_version` | Sends the configured secret in place |
| `betas` alone | In-place update |

**Replacement.** `vault_id` identifies the vault that the credential is created in and is one of the resource's two required arguments, alongside the authentication configuration `auth`. It cannot be updated in place. `secret_name` is the name of the environment variable and is immutable once the credential exists.

**In place.** `secret_value_wo` is the sensitive, write-only secret that is substituted into the agent's outbound requests, and responses never return it. Terraform does not store it and cannot detect a new value, so `secret_value_wo_version`, which accepts any number, has to be changed each time the secret changes. That change delivers the configured secret to the API, while the number is not sent.

The optional `betas` list supplies values for the `anthropic-beta` header. They are sent in addition to the provider's own `betas` and to `managed-agents-2026-04-01`, which is always sent. If the API stops accepting one of the values, correct the list and run:

```shell
terraform apply -refresh=false
```